Anthropic's forward deployed engineers, writing in "How to prepare for AI-driven code modernization projects," advise writing the certificate (the conditions every modernization change must meet) with the people who will review and promote changes into production. They recommend bringing in the developers, user groups, and business leads who depend on the codebase while the certificate and the agentic workflow are still being designed. According to the article, these people's expertise shapes what the certificate measures, and their early involvement earns their buy-in when changes reach review.